A developer for a bike-rental support agent has one Terraform configuration with two `provider "anthropic"` blocks. One has `alias = "admin"` and `profile = "admin"` for organization resources; the other has no alias and handles the agent. She has just signed in as admin and wonders which identity the second block will use.

At a terminal, the unaliased block of the beta Anthropic Terraform provider on the Claude API takes the active `ant` CLI profile. Claude Managed Agents resources need a credential acting in one workspace, so the active profile must be the workspace login. An `org:admin` login with `--profile admin` makes `admin` active, which is the wrong one. She checks for the `*` mark and switches before planning:

```bash
ant profile list
ant profile activate <profile>
```

The aliased block still uses `admin`, because it names that profile itself.